**Q: Zoom Probe SDK device check fails early. How do I tell whether permission or device listing broke?**

Use the approach in the Diagnostic Page Pattern, an example from the Zoom plugin's probe-sdk skill in Anthropic's knowledge-work-plugins repository. It asks for permission first and lists devices second, using `prober`, an instance of `Prober` from `@zoom/probesdk`. After each call it looks for an `error` property on the result and returns early with a `stage` label:

```javascript
const permission = await prober.requestMediaDevicePermission({ audio: true, video: true });
if (permission.error) return { ok: false, stage: "permission", error: permission.error };

const devices = await prober.requestMediaDevices();
if (devices.error) return { ok: false, stage: "devices", error: devices.error };
```

A `stage` of `"permission"` means the permission request failed, while `"devices"` means the listing failed. The `error` field carries the error from whichever call stopped the function.